**Q: Our Claude Desktop policy has a sandbox. That covers SSH remote sessions on Linux servers automatically, doesn't it?**

Only when two packages are present. If your policy has a sandbox, or the host's managed settings turn one on, Linux hosts need `bubblewrap` and `socat` installed. When either is missing, Claude Code's sandbox can't start, and shell commands run outside it unless a setting requires the sandbox.

Check each host before you install them, though. On a host that doesn't allow user namespaces, or that maps your users' logins to a confined SELinux user, installing both packages can make every sandboxed shell command fail.